**Q: I assumed one "branding" scope handles creating, editing and deleting name tags on a Zoom webinar. Am I wrong?**

Yes, each action has a separate granular OAuth scope. According to the granular-scopes reference in the Zoom plugin from Anthropic's knowledge-work-plugins repository, webinar branding name tags use:

```
webinar:write:branding_name_tag    # Create a webinar's branding name tag
webinar:update:branding_name_tag   # Update a webinar's branding name tag
webinar:delete:branding_name_tag   # Delete a webinar's branding name tag
```

Virtual backgrounds are treated as a different resource: Delete a webinar's branding virtual backgrounds is paired with `webinar:delete:branding_virtual_background`. Each of these four scopes also has `:admin` and `:master` variants, such as `webinar:update:branding_name_tag:master`.